**What an Access Transparency feed proves, and what it leaves open**

Access Transparency is a Claude Platform feature that writes a record to an organization's Compliance API Activity Feed when Anthropic personnel view its covered content. Reading that feed correctly starts with knowing what counts as an event.

The `anthropic_access` event type stands for human access and nothing else. Anthropic's automated safety systems and classifiers go on processing content as part of normal operation, and none of that work produces an `anthropic_access` entry. When a classifier runs on a request, an access event follows only if a human reviewer then looks at the content.

Automation can initiate exactly one kind of event: `cmek_preserve`, the preservation record. Anthropic writes it when content is preserved, and it does so whether a human reviewer or an automated safety pipeline started the preservation.

These rules fix the meaning of silence. A feed with no events says that no person at Anthropic has viewed the organization's covered content. It makes no claim that automated systems left the content unprocessed.

The feature is also purely a record. Enabling it neither gives Anthropic personnel access nor takes access away. The purposes for which they may access content come from the customer's agreement with Anthropic and from the Usage Policies, and those purposes are identical with Access Transparency on or off.